**I edited the YAML to add `github.com`. Am I done?**

I assumed saving the file was enough, and honestly I also assumed public hosts were open by default in self-hosted Claude Managed Agents.

**Answer:** Both assumptions need adjusting. Sessions can use only the Git hosts that you allow, GitHub included. A host has to appear under `git.allowed_hostnames` in your settings file before agents can clone from it or push to it:

```yaml
git:
  allowed_hostnames:
    - github.com
```

Editing the file isn't the last step of the setup: you also apply the change. Note that the file above gives read-only access, since pushing additionally requires listing branches in `git.allowed_push_refs`.